**Q: We use Claude accounts with IP allowlisting. To get work across apps going in Claude for M365, can't I just add our proxy vendor's whole egress range to the Claude allowlist?**

Not if that range is shared, because it would also admit the vendor's other customers. The better approach is to send `bridge.claudeusercontent.com`, the WebSocket bridge for work across apps, through the same proxy egress that `claude.ai` and `api.anthropic.com` use. You could do that by putting it in the same Zscaler app segment or Netskope steering policy, for example.

When that routing isn't possible, the fallback is to add the egress address your proxy uses for that domain to your Claude IP allowlist. Do so only if the address is dedicated to your organization.